Learners in a driving-theory app chat with Claude in practice mode, then tap a button to begin a mock exam with no hints. The app handles the tap by rebuilding its cached system prompt with different wording.

That rewrite has a cost. Prompt caching on the Claude API is a prefix match, so a byte changed anywhere in the prefix invalidates everything after it. For mode switches and injected state, the preferred approach is a mid-conversation system message: leave top-level `system` alone and append a system-role entry to `messages`. The cached prefix is preserved, and the instruction carries operator authority, as a direction from the application.

```python
messages = history + [  # history holds the earlier turns
    {"role": "user", "content": "I'm ready for the exam."},
    {"role": "system", "content": "Mock exam mode - give no hints."},
]
```

The chosen model must support mid-conversation system messages; an unsupported one returns a 400.